Even where software already compares a setting with Anthropic's recommendation, a person can usually put their own statement on record. On the Security posture page in claude.ai, this option covers most controls (recommended settings or practices), automatic as well as manual, and a passing or failing check does not remove it. What gets saved reflects the person's account of where the organization stands rather than a measurement. The term for this recorded statement is an attestation.